**A Remote Control session whose folder is missing**

When the folder a Claude Code Remote Control session needs isn't there, the session cannot start, and the fix depends on the state of the `claude remote-control` server. An exited server is relaunched with the same command from an existing folder. A server that is still up gives you two options: put the folder back and start the session once more, or shut the server down. The server's terminal names the missing path in quotes after `Session failed: working folder not found:`.